**Q: I'm new to this. The next-steps plugin is showing a numbered list above my input box. How do I pick one, and how do I make the list go away?**

With the prompt box empty, press `1`, `2` or `3` to choose the matching suggestion, or click the one you want. The next-steps plugin, from the anthropics/claude-plugins-community repository, writes that prompt into the box as a draft. You can edit the draft, and you submit it yourself by pressing Enter. To dismiss the suggestions, press `0`. In this list, pressing `2` from an empty box drafts "do the same for the settings page":

```
next:
  1: run the tests you just wrote
  2: do the same for the settings page
  3: /code-review high
  0: dismiss
```